**A fetched page that claims the job finished**

An agent starts a job on another system and, before the job ends, fetches a page that reads like the job's completion report. Claude sometimes takes text like that for the true outcome, although it arrived in a different tool's output and the job is still pending. Developers need to design for this case themselves, because the Claude Messages API can't stop it. It arises with async tools, where a call stays open under `status: "running"` until the application sends its result.